Installing `ant` is still necessary for API key users who want to run the CLI examples in the Claude Managed Agents (beta) quickstart. Choosing a Claude API key over `ant auth login` takes care of authentication, but the command-line tool itself has to be present. On macOS, Linux or Windows Subsystem for Linux (WSL), this installs it:

```bash
curl -fsSL https://platform.claude.com/install/ant.sh | sh
```

The installed CLI reads `ANTHROPIC_API_KEY` automatically.